**Q: A colleague told me to pick `/schedule` from the slash menu in Cowork, but it isn't listed. Was scheduling removed?**

Scheduling is still there, and only the menu item is gone. Claude Desktop v3.6556.1 (2026-10-22) removed `/schedule` from Cowork's slash menu, so your colleague's advice describes an earlier version.

You can still type `/schedule`. After that release, typing it fills in a request to schedule the task, like the Schedule button does. That leaves two ways to start in Cowork: use the Schedule button, or type `/schedule` yourself without waiting for it to show up in the menu.